**Best practices for `disable-model-invocation`**

`disable-model-invocation` is the Claude Code slash command frontmatter field that, when true, keeps the SlashCommand tool from invoking a command. The plugin-dev frontmatter reference attaches three pieces of advice to it. Use it sparingly, because it limits Claude's autonomy. Document the reason in the command's comments. Finally, consider whether the command should exist at all if it will always be manual. Its own example records the reason in a comment:

```markdown
<!--
MANUAL APPROVAL REQUIRED
This command requires human judgment and cannot be automated.
-->
```